**Four checks for production, two elsewhere**

Production gets four checks in one sample Claude Code plugin command: a full test suite (`test-full.sh`), a security scan (`security-scan.sh`), a performance audit (`perf-check.sh`) and a compliance check (`compliance.sh`). Non-production environments get two, namely basic tests (`test-basic.sh`) and a quick lint (`lint.sh`). All six scripts live under the plugin's `${CLAUDE_PLUGIN_ROOT}/scripts/` directory and are written in the same inline bash form:

```markdown
!`bash ${CLAUDE_PLUGIN_ROOT}/scripts/lint.sh`
```

The two lists belong to `run-checks.md`, from the command-development skill of the plugin-dev plugin in anthropics/claude-plugins-official.